Claude Duet (research preview), the proactive agent that works in the apps connected to your Claude account, checks those accounts at set intervals. Between tasks, it looks at your connected apps every few hours and messages you when something needs you. Because the checks are periodic, an urgent item can arrive in the gap between two of them, and Claude Duet can miss it.